Small patches are easier for reviewers to check and carry less risk of adding new bugs. A model writing a security fix should therefore be prompted for the smallest change that resolves the root cause, leaving out refactoring, drive-by cleanups and reformatting. When a generated patch proves too invasive, it should be simplified. This advice on minimal patches appears in "Using LLMs to secure source code," the guide Anthropic published on May 27, 2026.